No special client library is needed to talk to Managed Agents on your own server. The official SDK, the `ant` CLI, and cURL all work, because the server exposes the same API as the service that Anthropic hosts. What a developer swaps is the destination and the credential: requests go to the server's address, and they carry the server API key rather than a Claude API key. This deployment is called self-hosted Claude Managed Agents.